On the Claude API, automatic model switching for Claude Fable 5.2, Fable 5.1, and Fable 5 is not active by default. Automatic switching is the feature that re-runs a request blocked by Fable safeguards on another Claude model. The Claude apps take the opposite default: there it is enabled the first time a user selects a Fable model and stays on unless turned off. An API integration gets no fallback until the customer opts in and configures one.